The Managed Agents builder in the Claude Console, in beta on every model, supports twenty models. Three are Fable models: `claude-fable-5-2`, `claude-fable-5-1` and `claude-fable-5`. Four are Mythos models: `claude-mythos-5-2`, `claude-mythos-5-1`, `claude-mythos-5` and `claude-mythos-preview`. Two are Haiku models: `claude-haiku-5-5` and `claude-haiku-4-5-20251001`. Opus and Sonnet models make up the remaining eleven.